# Ticket or no ticket: routing outcomes of the Security posture check

When you connect the daily Security posture check to a ticket queue, several events need an explicit routing rule. The check compares stored Activity Feed attestation activities with the Compliance API's Security posture endpoint, sorts controls into decision-table rows, and uses placeholders to stand in for what either source lacks.

| Event | Needs a person? |
| --- | --- |
| Row 10 (attestation shown, activity missing) or row 11 (`failed`, `null` `current_value`, no stored `control_failed` attestation) on your first run | No: store the placeholder at once |
| Row 10 placeholder resolved because two runs in a row lacked the attestation | Yes, with three exceptions |
| Row 9 placeholder resolved because the attestation shows as `failed_check_accepted_risk` | Yes, once |
| Earlier 200, then 404 on several runs in a row | Yes, once |

**The three exceptions.** Skip the review if a newer stored activity for the control explains the resolution, if an unresolved row 10 mismatch for the control explains it, or if both runs show `descriptive`.

**The row 9 ticket.** Row 9 is a stored `accepted_risk` activity with `attestation` `null` and `status` `passed`, `matches_profile`, or `exceeds_baseline`. The ticket should say that the risk is in effect.

**The 404 ticket.** Assign it to ask someone with access to the Security posture page whether the page was turned off for the organization. If it was not, the next contact is your Anthropic representative.

A silent first run can still lead to action later. Take `oauth_conditional_access` with nothing stored and an `attestation` in `state` `review_due`. Run 1 fits row 10 (Look into) and stores a placeholder without review. With the same response on run 2, the placeholder makes it row 5 (Expected), and you act once on `review_due`.